Before a monthly coaching session, Owen, who supervises a software help desk, wants figures on how his team's phone lines performed and some recorded calls to play back. He asks an engineer which requests supply each.

Two GET endpoints in the Zoom Phone API's Call Queues group apply. Both are in the Phone reference of the partner-built Zoom plugin in Anthropic's knowledge-work-plugins repository:

```
GET /phone/call_queue_analytics                   callqueueanalytics
GET /phone/call_queues/{callQueueId}/recordings   getCallQueueRecordings
```

The first lists call queue analytics. Its path stands alone as `/phone/call_queue_analytics`, with no queue ID in it, and its operation ID `callqueueanalytics` is written entirely in lowercase. The second gets the recordings of one queue, so the engineer supplies that queue's `callQueueId`. Both paths attach to `https://api.zoom.us/v2`, and the exact scopes for each operation should be checked on Zoom's API Hub before implementation.